`enabled: false`, nested under `workflows:`, is the server-wide off switch for dynamic workflows (beta) in self-hosted Claude Managed Agents. Add it to the YAML settings file, not to `.env`, and apply the change:

```yaml
workflows:
  enabled: false
```

To verify the result, try to create an agent with this multiagent configuration:

```json
{ "type": "multiagent_20261001", "workflows": { "type": "enabled" } }
```

The server responds with a `400` error that includes `this server runs no workflows`.